A school district's rollout checklist has one box: "pre-check passed, done." The district has content scanning on, and its next repository change updates a grading plugin and adds a new timetable plugin.

That box claims too much. Marketplace validation in the Claude Enterprise Plugins API performs only the content checks a synchronization starts with, and it never runs the content scan. A plugin with no errors in the report can still fail or be skipped later.

Files that the scan cannot check are one example, since validation reports no error for them. With scanning on, the grading update would be skipped if the synchronization finds the problem, leaving the served version as it was. The timetable plugin, being new to the marketplace, would be stored, but its scan would end `errored` and withhold it from members. The checklist needs a second box for confirming the outcome after synchronization.